The only developer at a furniture-repair marketplace keeps a text file of the IDs her agent prototype has created, and the file no longer matches reality. She would like a small admin script that asks the platform directly.

Claude Managed Agents exposes this housekeeping through the Ruby SDK's beta namespace. An environment is what a session is created against, and `client.beta.environments.list` returns the environments. Given one ID, `client.beta.environments.retrieve` fetches that single environment. A session she no longer wants is removed with `client.beta.sessions.delete`, which takes the session's ID.

```ruby
require "anthropic"

client = Anthropic::Client.new

environments = client.beta.environments.list
env = client.beta.environments.retrieve(environment.id)
client.beta.sessions.delete(session.id)
```

Here `environment` and `session` are objects returned earlier by the respective `create` calls. The first two calls sit under `environments`, while session removal sits under `sessions`.